**Q: bedrock-runtime, InvokeModel, `role: "system"` inside `messages`. Which models?**

Twelve models accept mid-conversation system messages (system instructions appended partway through the `messages` array) on Amazon Bedrock (bedrock-runtime):

- Claude Fable 5.2, Claude Fable 5.1 and Claude Fable 5
- Claude Mythos 5.2 and Claude Mythos 5.1
- Claude Opus 5.6, Claude Opus 5.5, Claude Opus 5 and Claude Opus 4.8
- Claude Sonnet 5.6 and Claude Sonnet 5.5
- Claude Haiku 5.5

Claude Mythos 5 is missing from this list, even though it supports the feature on the Claude API. The support applies to Messages API requests sent through InvokeModel; Converse doesn't offer the feature. For a model outside the list, move to a supported one or put the instruction in the top-level `system` field.